Session transcripts stay stored until you remove them, because each session is a stateful resource in the beta Claude Managed Agents product. On eligibility for zero data retention (ZDR), the general answer for Managed Agents is no. The single case that qualifies combines two conditions: the deployment is self-hosted Managed Agents, and the arrangement is Legacy ZDR.